TTL, short for time-to-live, is the lifetime of a Claude prompt cache entry, and its clock begins when the request that writes or reads the entry starts. It does not wait for the response to finish, so the minutes that the model spends generating come out of the lifetime. With the default 5-minute TTL, a generation lasting 4 minutes leaves roughly 1 minute in which the next request must start before the entry expires.